**How do I feed my Rust function a canned Claude reply so its test gives the same result every run?**

Use the mock that ships with Anthropic's beta Rust SDK. It sits behind the `test-util` feature:

```bash
cargo add --dev anthropic --features test-util
```

In the test, create a `MockHttpClient`, queue the reply you want, and give the resulting client to your function:

```rust
let api = anthropic::transport::mock::MockHttpClient::new();
api.push_message(Message::mock("Hi"));
let client = api.client();
// pass `client` to the code under test
```

`Message::mock` builds the canned message, `push_message` puts it in the queue, and `api.client()` produces the client to hand over. This is easiest when your function accepts a client as an argument rather than creating one internally.